# OAuth vocabulary used for Zoom integrations

Zoom's authorization flows go by industry names, and the `zoom-oauth` skill of the Zoom plugin (in anthropics/knowledge-work-plugins) defines the terms behind them. The terms fall into two groups: those that count the parties in an exchange, and those that describe whether an app can hold a secret.

Counting parties gives the "legs". Two-legged OAuth has no user in it, and the exchange is client ↔ server. Three-legged OAuth brings a user in, making it user ↔ client ↔ server. A related abbreviation, M2M, stands for Machine-to-Machine and refers to backend services.

The second group concerns clients. A confidential client can keep secrets, and backend servers are the skill's example. A public client cannot, with mobile apps and SPAs as the examples, and the skill directs such clients to PKCE. That abbreviation expands to Proof Key for Code Exchange. PKCE is specified in RFC 7636 and, according to the skill, is pronounced "pixy".

User Authorization shows both groups at work. This Zoom use case runs on a General app with the grant type `authorization_code`, and the industry calls it the Authorization Code Grant or three-legged OAuth, the kind in which a user takes part. The skill recommends it for an app built for other users or accounts when the device has a browser. Whether PKCE joins the flow depends on the client: a mobile app following User Authorization is a public client, so the skill has it add PKCE.